Only ready servers should receive requests in a Kubernetes deployment of self-hosted Claude Managed Agents. How you meet that rule depends on the route. Going through the `cma-server` Service satisfies it with no extra work. Bypassing the Service and targeting server pods directly puts the job on your load balancer, which has to check each pod and leave out one that answers `503`. The path to probe for this is `/cma-server/readyz`.